Oh Ju-young of Lotte Homeshopping set out the Korean retailer's AI ambitions in Anthropic's case study of its Claude-powered assistant Moni. "We're transforming AI from a support tool to the primary engine of our quality systems," Oh Ju-young said. A forecast about work beyond quality assurance (QA) followed: "What begins in QA will soon enhance everything from broadcast production to customer service." The second statement was a prediction, not a reported result.